Sales at a lab-protocol assistant promised a university research group that usage would halt at a fixed monthly amount. The developer's first idea is to watch the group's token count in the Claude Console and switch them off once it passes a threshold.

For customers linked through Claude Platform OAuth (beta), the figures on the User profiles page shouldn't be used to stop usage at an amount the app owner chooses. They refresh about once an hour, a request can take a few hours to show up, and the page doesn't display what the customer paid or the customer's rates.

The customer's own spend caps are what stop usage at a set amount, so the research group should rely on those. The app still handles the `403` codes and the two `402` billing errors on every request that bills the group.